A product designer finishes a set of screens in Figma, then waits weeks for developers to rebuild them by hand. Builder.io, listed under Creative content in the Powered by Claude directory, targets that gap. It is a visual development platform that transforms design into production-ready code using AI. According to its listing, Builder.io integrates with Figma, any Git provider and a team's backend, and it makes those connections through MCP (Model Context Protocol) and native integrations. Her Figma designs and the developers' Git repository are therefore both among the systems it connects to. The listing says Builder.io leverages Anthropic to help teams generate and edit UI components, accelerating how they build, iterate and ship digital experiences.